**Q: I want both an equity research and an IB/M&A tear sheet for one company from the S&P Global skill. Won't Claude just calculate net debt afresh for each one?**

It is instructed not to. Data Integrity Rule 5 of the tear-sheet skill (S&P Global plugin, anthropics/financial-services) says that if the S&P Global tools return a pre-computed field such as net debt, EBITDA or FCF, Claude uses that value directly. Manual computation is only for fields the tools don't return, which reduces discrepancies.

Rule 6 covers multiple tear sheets for the same company. Claude must reuse the same retrieved values instead of re-querying or re-computing per report, so net debt, revenue, EBITDA, margins and growth rates match exactly across all outputs.